**Computer toolset: the display is an attack surface**

The SDK computer toolset (beta, for Python and TypeScript) lets Claude work a desktop from screenshots, so screen content steers the next action on any supported model, such as `claude-opus-5-6`. A webpage or a notification can try to exploit this, aiming to get keystrokes sent to the wrong window or to set off an action with real effects. Regard all of it as untrusted, window titles and clipboard text included. Never execute such content or forward it without checking it first.